`temperature` at its default value is still a risk in a Messages API request to Claude Opus 5.6, and the same holds for `top_p` and `top_k`. Sending any of these three sampling parameters can return a 400 error whatever the value. Code written for Claude Opus 4.6, Claude Opus 4.5 or Claude Opus 4.1 should omit all three instead of resetting them, and should guide the model's behavior through the prompt.